**Priority Tier: who has to replan for Claude Opus 5.6**

Priority Tier can't be counted on in a Claude Opus 5.6 capacity plan when two conditions hold together: you have a Priority Tier commitment, and your Messages API workload runs on Claude Opus 4.8, 4.7, 4.6, 4.5 or 4.1. In that case, plan the new model's capacity without it. The migration checklist attaches this item to those five Opus versions only, and doesn't show it for Claude Opus 5.5, Claude Opus 5, Claude Sonnet 5.6, Claude Sonnet 5.5 or Claude Sonnet 5.